**Questions and answers: motivating and validating AI skills**

These answers reflect the positions taken in Anthropic's Enterprise AI Transformation Guide.

*Our pilot worked. Can we simply repeat it in other departments?*

The guide says that scaling demands more than replicating what worked. Organizations have to develop real capability at each of their levels, and it frames training as a strategic chance to upskill the workforce, as opposed to a compliance box to be checked.

*How can training avoid feeling like an obligation?*

Hackathons are the guide's example of experiential learning. They bring energy and experimentation to what could otherwise feel like mandatory corporate training. Teams compete on real business problems using AI and learn organically as they go. The guide claims that the enthusiasm this builds is something top-down mandates can never produce.

*How do we know that people have actually gained the skills?*

One option the guide raises is a certification program, which validates competency while fueling ambition for continued growth. It recommends multi-level credentials running from foundational literacy through advanced practitioner status. The condition is that proficiency must be shown through real-world assessments and not through multiple-choice tests.

*We have strong numbers. Is publishing them enough to get others on board?*

Rarely, according to the guide, which says executives and employees need stories that bring data to life. It advises building compelling narratives around quantified results. If a sales team used AI to bring proposal turnaround down from 5 days to 2 hours, the guide would have the organization share the story behind that change in addition to the metric.